**External Storage IDs on Claude Platform on AWS**

Claude Platform on AWS identifies some External Storage differently from the usual `estrg_` ID. External Storage is a beta Claude API resource: a bucket in the organization's own cloud account that Anthropic writes inference data to. When the storage's `provider_config.type` is `aws` and it is accessed through Claude Platform on AWS, its ID is the bucket ARN, in this form:

```
arn:<partition>:s3:::<bucket_name>
```

The `<partition>` part is the partition of the bucket's region. This ARN goes into the `external_storage_id` path parameter of the Activate External Storage method.